The report-builder skill in Anthropic's small-business plugin gives Claude a rule about order of work: read `saved_reports.md` before asking the business owner any questions. That file holds the report definitions the owner has already built, so it may already contain the answers. The instruction appears in bold in the file itself, followed by its reason: re-interviewing someone about a report they defined last month is "the fastest way to make this skill feel broken."